"DRAFT - FOR COUNSEL REVIEW ONLY" is the marking that Claude is told to put on a draft offered in place of a final response once a legal inquiry proves unsuitable for a template. Four actions come before that offer. Claude is to halt without producing the templated response, tell the user an escalation trigger was found, say which one and why it matters, and suggest where the matter should go: senior counsel, outside counsel or a specific team member. The sequence of Stop, Alert, Explain, Recommend and Offer is defined in the legal-response skill of Anthropic's Legal Productivity Plugin.